A backend developer chasing a checkout bug watched her coding assistant list three possible causes, check the first, and then drop the other two. She wondered whether it had cut corners.

In Claude Code this is expected behavior. Lydia Hallie, a member of technical staff on the Claude Code team, explains in her July 7, 2026 article "Choosing a Claude model and effort level in Claude Code" that Claude's plan is not frozen. As results come in, Claude updates its progress and how certain it is. If step 1 of a three-hypothesis debugging plan finds the bug, investigating hypotheses 2 and 3 may no longer be necessary. Claude typically says so explicitly, along the lines of "the first check found it, so the remaining checks aren't needed," and skips ahead. Users see this when task lists get revised mid-run.